**How to publish and update a status page with the Project Artifact plugin**

Project Artifact, a plugin listed in the Claude plugin marketplace, turns project material into a tabbed status page and publishes it as a shareable claude.ai artifact.

**1. Check the prerequisites.** The plugin requires the built-in Artifact tool, which is what publishes the page, and that tool needs a claude.ai login. The gh CLI, GitHub's command-line tool, is optional, though it is recommended if your project is based on GitHub.

**2. Run the command with a project name.**

```
/project-artifact my-project
```

**3. Point it at your project sources.** These can be repos, docs, and trackers. The plugin gathers context from them, generates a self-contained HTML page, and publishes that page as a private artifact.

**4. Share the page.** Because pages default to private, sharing is a step you take yourself. Do it from the claude.ai viewer when you want teammates to see the status.

**5. Update it later.** When the project has moved on, say:

```
refresh the artifact
```

The plugin redeploys the page to the URL it already has and gives you a delta summary, which is an account of what changed.